Instead of reading every 10-K annual report, a person researching a company in Claude can ask a question and receive a single answer. That answer brings together the filings, transcripts and estimates that matter, with the material ranked and cited. This is the claim that Bigdata.com makes for itself on its page in the Claude marketplace.